SEP-2484, a Model Context Protocol (MCP) proposal created 2026-03-27, strengthens the foundation of SEP-1730 (SDK Tiering) while leaving its tier definitions and thresholds unchanged. It also keeps accepting conformance scenarios that cover existing specification behavior and are not tied to a new SEP. Those contributions are not required to carry a traceability file, the YAML mapping of requirements to checks.